**Connect storage on Claude Models on Google Cloud (Anthropic managed)**

On Claude Models on Google Cloud (Anthropic managed), the Claude Console's **Connect storage** dialog, which sets up a customer-owned bucket for the Enterprise Frontier Safeguards beta, doesn't ask you to choose a provider. It also fills in the number of the project whose organization will use the bucket. Any other behavior means that you're in the wrong organization. To fix that, open the Claude Console from that project.